# Worked example: getting Claude Code running on a shared Mac

Priya keeps a project in `~/Documents/site` on a Mac that several people use. Her uid is 501.

**First attempt.** Running `claude` fails with `EPERM` for the working directory. She tries `ls` and gets `Operation not permitted`, and `sudo ls` fails identically. On macOS, this pattern in `~/Desktop`, `~/Documents`, `~/Downloads` or iCloud Drive usually means the system is blocking the terminal app from the folder. She quits the terminal with Cmd+Q, reopens it and returns to the project. Since `ls` still fails, she turns on the folder for her terminal app under **System Settings > Privacy & Security > Files and Folders** and reopens the terminal once more.

**Second attempt.** Claude Code now objects to the private temp directory that it creates at startup:

```text
Temp directory /tmp/claude-501 is owned by uid 502, expected 501. Refusing to use it — another user may have pre-created it. Set CLAUDE_CODE_TMPDIR to a directory you control, or ask an administrator to remove it.
```

Priya leaves that path untouched and picks a location of her own:

```bash
mkdir -p "$HOME/tmp"
export CLAUDE_CODE_TMPDIR="$HOME/tmp"
claude
```

The session starts. Setting `CLAUDE_CODE_TMPDIR` this way is available for any of the temp-directory failures, not only an ownership mismatch.

**A variation.** Had the error said `/tmp/claude-501 is not a directory`, Claude Code would have been refusing the path because it might be an attacker-planted symlink. The repair is to delete the link that the error names while leaving its target alone, then start Claude Code again:

```bash
rm /tmp/claude-501
claude
```